Renée has inherited a travel-search MCP connector from a colleague who changed teams. She has three questions: what Anthropic objected to earlier, how to correct an outdated description, and whether anyone is using the thing.

All three belong to managing the connector's Claude directory listing, where a developer can read reviewer feedback, edit the listing, and check the connector's metrics. Renée opens the connector from the submissions list in the developer portal at claude.ai/directory/manage. When the status is **Changes requested** or **Not approved**, **View feedback** shows Anthropic's notes. If she edits a **Published** connector, the live listing stays until the edit is approved. Editing an **Approved** listing before publishing returns it to draft for another review. A published connector has health and usage metrics, covered with the rest on Anthropic's "Manage your directory listing" page.